**Breezy HR MCP: company, pipeline and position tools**

Breezy HR MCP connects Claude to a Breezy Hire instance, and its Claude marketplace listing names six tools for retrieving company, pipeline and position data:

- `get_company`
- `get_company_questionnaire`
- `get_company_template`
- `get_pipeline`
- `get_position`
- `get_position_custom_attributes`

They sit in the tool list alongside a larger group whose names begin with `get_candidate` and which retrieve candidate data.